**Q: On Claude Platform on AWS, what goes in a workspace's `external_key_id`, and are there rules about the key's Region or account?**

For an AWS KMS key on Claude Platform on AWS, the value of `external_key_id` is the key's ARN. Your organization's own key has to meet two Region rules: it must be a single-Region key, and it must be in the same Region as the Workspace. The account matters too. If that key is outside the Workspace's AWS account, it can be attached only by updating an active Workspace. The field identifies the Workspace's customer-managed encryption key (CMEK), and the Anthropic Terraform provider exposes it on the `anthropic_beta_workspace` data source as a read-only attribute.